**Releasing and versioning Claude Code plugins**

A Claude Code plugin can place a version constraint on another plugin, and releases are marked by git tags. Versions 2.1.118 through 2.1.120 of Claude Code built out the tooling around these two ideas.

Tagging came first. Version 2.1.118 added `claude plugin tag`, a command that creates release git tags for plugins and validates the version. The same release made one consequence of constraints visible: when auto-update skips a plugin because of another plugin's version constraint, the skip is shown in `/doctor` and in the Errors tab of `/plugin`.

Version 2.1.119 then changed what happens to a constrained plugin. One that is pinned by another plugin's version constraint auto-updates to the highest git tag that satisfies the constraint. That release also carried a security fix for marketplaces: the `blockedMarketplaces` setting now correctly enforces its `hostPattern` and `pathPattern` entries.

Validation grew more accepting in 2.1.120. The `claude plugin validate` command allows these fields:

| File | Newly accepted fields |
|---|---|
| `marketplace.json` | `$schema`, `version`, `description` (at the top level) |
| `plugin.json` | `$schema` |

Plugins also gained something new to distribute. Since 2.1.118 they can ship themes in a `themes/` directory. This accompanied the arrival of named custom themes, which users create and switch between from `/theme` or edit by hand as JSON files in `~/.claude/themes/`.